Knowing how many approvers have really been routed after a contract review means checking files on disk. The evidence is the set of `escalation-*.md` drafts that `escalation-flagger` has produced since the review was written, found in the review folder or the matter folder. Because every such draft names a single approver, counting the drafts gives the routed total. Claude is instructed to make this count by the `stakeholder-summary` skill, which belongs to the commercial-legal plugin in Anthropic's claude-for-legal repository.